Running both the Claude Platform and Claude Enterprise means an organization can hold two analytics credentials, one per API. A shared place in the Admin API reference does not make the Claude Code Analytics API and the Claude Enterprise Analytics API one API. Enterprise analytics takes an Analytics API key from claude.ai and cannot be reached with the key that Claude Code analytics uses, the Console Admin API key.